**I've shipped plenty of Mac apps, and my understanding is that with the Zoom Meeting SDK I can register a delegate whenever it's convenient and drop my coordinator once setup finishes. Some callbacks are going missing, but surely that's unrelated?**

Both habits go against what the Zoom plugin's macOS troubleshooting guide advises for missing callbacks, which it calls delegate callback gaps. On timing, the guide says delegate and controller registration must happen before a feature is used, so move registration ahead of the first use of that feature. On object lifetime, it says coordinator and service objects must stay strongly referenced through the session lifecycle, which rules out releasing the coordinator after setup. The guide ships with the partner-built Zoom plugin for Claude in the `anthropics/knowledge-work-plugins` repository.